**Which key scope lets me read a flagged message in Claude's Compliance API?**

*I figured there's a scope I forgot to grant.*

A key is the wrong credential for that call: reading a flagged message takes an access token instead. In the Compliance API, both the type of a credential and its scopes decide what it reaches:

| Target | Credential |
| --- | --- |
| Activity Feed (`GET /v1/compliance/activities`) | Any key with the `read:compliance_activities` scope |
| Safety Case endpoints | Some Compliance Access Keys and Console Admin API keys |
| A flagged message | An access token |
| All remaining endpoints | A Compliance Access Key carrying the relevant scope |

The word "some" in the second row matters, since not every key of those types is accepted by the Safety Case endpoints.